A product designer at a fitness studio wants the embedded class video to be resizable, the info panel to show particular meeting details, and the meeting toolbar to carry a button of the studio's own. Her developer asks where such settings belong.

In Component View, the embeddable mode of the Zoom Meeting SDK for Web, they go in the `customize` option of `client.init()`. The zoom-meeting-sdk-web skill in the Zoom plugin of Anthropic's knowledge-work-plugins repository shows three parts. `video` accepts `isResizable` and `viewSizes: { default: { width, height } }`. `meetingInfo` is an array whose values are 'topic', 'host', 'mn', 'pwd', 'telPwd', 'invite', 'participant', 'dc' and 'enctype'. Each entry in `toolbar.buttons` has `text`, `className` and `onClick`.

```javascript
customize: {
  video: { isResizable: true, viewSizes: { default: { width, height } } },
  meetingInfo: ['topic', 'host', 'participant'],
  toolbar: {
    buttons: [
      {
        text: 'Custom Button',
        className: 'custom-btn',
        onClick: () => { console.log('Custom button clicked'); }
      }
    ]
  }
}
```